`managed-agents-2026-04-01` is the beta header that the Claude Managed Agents agent toolset requires. The agent toolset is the collection of built-in tools, including `bash`, `read`, `write`, `edit`, `glob` and `grep`, that Claude can use on its own during a session. Because the toolset is in beta on every model, this header is needed whichever model the agent uses.